Many hosting environments cannot support long-lived connections, and SSE streams cause problems there. That limitation affected the HTTP transport of the Model Context Protocol (MCP), where a server used an SSE stream to send requests such as elicitations, which ask the client for more information. Lessening how much the HTTP transport depends on SSE streams is one of the outcomes described in the proposal created on 2026-02-03 and known as SEP-2322, Multi Round-Trip Requests.